Kwame publishes a cycling club's route notes through a server he wrote. The files have no extensions, so a client cannot tell from the names that they are Markdown. He also wants to signal that the notes are meant for riders to read.

Two optional fields on the `Resource` type in the Model Context Protocol (MCP) 2026-07-28 schema handle this. A `Resource` is a known item the server can read. Its `mimeType` string gives the MIME type if known, for example `text/markdown`. Its `annotations` field carries an `Annotations` object, which the client can use to inform how the item is used or displayed.

```json
{
  "uri": "file:///routes/coastal-loop",
  "name": "coastal-loop",
  "mimeType": "text/markdown",
  "annotations": { "audience": ["user"] }
}
```

Here `audience` names who the content is intended for. Where Kwame does not know a file's type, he simply omits `mimeType`.